**I'm consulting for a company that buys Claude Enterprise by the seat. Will the organization analytics API give me enough to work out their token rates?**

Possibly not. On seat-based Claude Enterprise plans, both Usage and Cost Analytics API endpoints, `/v1/organizations/analytics/cost` and `/v1/organizations/analytics/usage`, reflect usage credits only. The usual method of dividing cost amounts (in cents) by matching token counts over the same range may therefore not produce per-token rates for this customer. Anthropic's current Pricing page is the first place to look for per-model rates and multipliers. If you can't reach it and can't derive rates from the two endpoints, ask your client for their current rates instead of filling in remembered prices.